**Segment 1 has to finish before the rest, but after that they can all run at once. Correct?**

Correct. In the QuickDesign UGC video pipeline, Segment 1 is generated first because later segments depend on its audio, which they receive as a voice reference through `--reference-audio`. Segments 2..N are independent of one another, so their Seedance 2.0 reference-to-video calls run in parallel. Total wall time is roughly Segment 1's time, plus the longest parallel segment, plus concatenation of the clips. The pipeline document puts that at about 6-8 minutes for 36 seconds of output. One pause sits in between: on multi-segment plans, the user must approve Segment 1 before audio extraction and the parallel calls begin.